**I set up OpenTelemetry near the end of my startup code, after a warm-up request to Claude. Will the Anthropic SDK still trace that warm-up request?**

To trace that request, move the setup ahead of it. The Anthropic SDK relies on the tracer provider that your application registers (the OpenTelemetry object that creates spans and passes them to your exporter), and the provider has to be registered before the first SDK call that you want traced. In Python, that means running `trace.set_tracer_provider(provider)` first and sending the warm-up `client.messages.create(...)` call afterward. The rule is about order: find the earliest call that you care about, and put registration above it.